**Q: A teammate says turning on async tools makes every tool call in a Claude request asynchronous, server tools included. True?**

That's mistaken. On the Claude Messages API, calls to server tools can't be async. The same holds for calls through the MCP connector and for programmatic tool calling. An async call is one that can keep running and deliver its result later in the conversation, and these three kinds of call can't work that way.

You can still use those features in a request that has async tools: they are supported, with limits. Two other features have the same "supported with limits" status beside async tools, namely message threads and server-side fallback. Review the limits for each one that your agent uses before combining them.